**Why did Descript move from fixed AI pipelines to an agent? I'd have thought adding a prompt box would cover the odd requests.**

The fixed pipelines worked for their specific use cases but broke down at the edges. Descript's "Edit for clarity" feature, for example, would chunk a script, send it to an LLM, and batch-apply the cuts. If a user wanted edits on only a few paragraphs, or wanted the edits placed in a new composition instead of changing the original, the rigid orchestration could not accommodate it. A prompt box did not solve this. Rachel Bloch Mellon, Descript's Head of AI Engineering, said: "Sometimes users would want something that was a little bit different, and even with an open prompt box, it just wasn't going to work." Descript then built Underlord, its Claude-powered agent, as a fully agentic system.